`oauth-errors.md` is a reference file in the oauth skill of the Zoom plugin, a partner-built Claude plugin in the anthropics/knowledge-work-plugins GitHub repository. The plugin supports planning, building and debugging Zoom integrations. The file holds a table of Zoom OAuth error codes, and each row gives the code, its error message, a description of possible causes and a recommended mitigation. It cites Zoom's OAuth developer documentation at https://developers.zoom.us/docs/integrations/oauth/ as its origin. A shorter Common Issues Quick Reference table follows, pairing symptoms with what to check.